A cheaper Claude Sonnet 5 request does not have to fall below familiar quality: the level under its default is comparable to Claude Sonnet 4.6 at `high`. That level is `medium` effort. It has to be requested, because Claude Sonnet 5 otherwise runs at `high`, suited to coding, agentic work and complex reasoning, on both Claude Code and the Claude API. Effort is the token-spending control, set like this in Python:

```python
client = anthropic.Anthropic()

response = client.messages.create(
    model="claude-sonnet-5",
    max_tokens=4096,
    messages=[{"role": "user", "content": "Compare queues and event streams."}],
    output_config={"effort": "medium"},
)
```